**Stop reasons of an idle thread**

An idle thread's stop reason, in Claude Managed Agents with async tools (beta), tells why it halted. `requires_action` means that a call waits on you and nothing else can continue without an answer; `stop_reason.event_ids` names every call waiting on you at that moment. `end_turn` means that you interrupted the agent, or that it waits with no script open and nothing left to read. A thread can also go idle after a stop, such as the budget.